**Q: OK, I've got an eval for my Claude app and a baseline score from `/claude-api build-eval`. The whole point was to push that score up. What do I run now?**

Run `/claude-api hillclimb`. It is the claude-api skill's workflow for hill-climbing on an eval, which means working to improve the app's results as that eval measures them.

By the end of `/claude-api build-eval` you have a reviewed input set, a validated grading method, a runnable script and a baseline number, with artifacts under `.claude/hillclimb/<flow>/`. Hill-climbing is the next step when improving on that eval was your reason for building it. If `/claude-api hillclimb` is what sent you to build the eval in the first place, finish making the eval durable and then return to that workflow.